# Handover note: upgrading our Microsoft Foundry chat assistant from Claude Sonnet 5.5 to Claude Sonnet 5.6

Hi Ines,

You are taking over the upgrade, so here is what needs attention in our Messages API code and our deployment.

Start with the history trimmer. It rewrites old messages to shorten them, and then we send the conversation back with its thinking blocks. Claude Sonnet 5.6 returns errors by default for edits to earlier turns: everything ahead of a returned thinking block has to stay as it was. It's one of the largest changes from Claude Sonnet 5.5, and code from Claude Sonnet 5 or Claude Haiku 5.5 runs into it too.

Next is effort, the parameter that governs how much the model thinks. We never set it, so Claude Sonnet 5.5 gave us `high`, the default it shares with Claude Sonnet 5. On Claude Sonnet 5.6 an unset value means `medium`. Please decide on a level and write it down. This Python request, shown with the Claude API client, states it openly:

```python
client = anthropic.Anthropic()

response = client.messages.create(
    model="claude-sonnet-5-6",
    max_tokens=4096,
    messages=[{"role": "user", "content": "Summarize my open orders"}],
    output_config={"effort": "high"},
)
```

In Foundry, deploy the model with **Custom settings** and pick the hosting option on purpose, as it determines where prompts get processed. **Hosted on Azure** is the default. Some features don't work with it, and it isn't offered to every Azure subscription, so check ours on both counts.

Claude can help with the code. `/claude-api list what breaks moving to claude-sonnet-5-6. Don’t edit code.` reports problems without touching files, and `/claude-api migrate this project to claude-sonnet-5-6` carries out the migration.

Marek